**What's a skill in Claude Code? Do I have to call it myself every time?**

You don't have to. A skill is a `SKILL.md` file holding instructions, knowledge, or a workflow that Claude adds to its toolkit, and it can come into play in two ways. Claude loads it automatically when it's relevant to what you're doing, or you trigger it yourself by typing `/skill-name`, substituting the skill's own name. A skill at `.claude/skills/deploy/SKILL.md`, for instance, gives you `/deploy`. The format follows the Agent Skills open standard, and Claude Code adds two things beyond that standard: invocation control and subagent execution.